A producer at a small agency is cutting a coat commercial where a narrator speaks and the person on screen stays silent. He wonders what can move the story along when nobody in the frame is talking. The QuickDesign skill answers directly: for voiceover commercials, where the model is not speaking, the narrative arc is in "gaze / posture / prop", not in mouth movement. The arc is the planned 3-beat storyline of open, reveal and close that gives a multi-segment video's cuts their meaning.

In practice, the producer writes each segment's action line around where the model looks, how she stands, or what happens to an object. The skill's gaze example, from a perfume promo, shows the pattern: she looks off-camera, slowly turns to lock eyes with the lens, then holds the gaze with a slight smile.